"Model IDs and versioning" and "Model deprecations" are separate Claude Platform pages with separate jobs. The first, at https://platform.claude.com/docs/en/about-claude/models/model-ids-and-versions, explains how model IDs, aliases and pinned snapshots work. The second, at https://platform.claude.com/docs/en/about-claude/model-deprecations, gives lifecycle status and retirement commitments for every Claude model. For Claude Opus 5, the ID `claude-opus-5` belongs to the first topic and the status Active (legacy) to the second.